**Mentor and new engineer: who is calling a server behind a Claude Enterprise MCP tunnel?**

*New engineer:* Our inventory MCP server is only reachable through the MCP tunnel, the connection that lets Claude call servers in our network. Can I skip sign-in?

*Mentor:* No. Start with what Anthropic's side gives you. Anthropic restricts access to the tunnel, and that keeps out callers on the internet. A system positioned between Anthropic and our proxy is a different matter. It can drop traffic, and it can send requests of its own to the proxy.

*New engineer:* Even with the TLS session from Anthropic to the proxy?

*Mentor:* That session doesn't prove that Anthropic sent a request. The MCP server has to authenticate its callers itself.

*New engineer:* Then the proxy could check for us.

*Mentor:* The proxy never authenticates whoever calls it. A process on our own network that reaches the proxy reaches the servers behind it. The tunnel doesn't authenticate to those servers either.

*New engineer:* What do I put on the server?

*Mentor:* Require OAuth, as the MCP authorization specification describes. It is the layer that blocks unauthorized use of your tools once traffic has arrived at the server. Also check whether you need to set up OAuth sign-in through the tunnel.

*New engineer:* Only the warehouse team should use this server. Does the route handle that?

*Mentor:* It doesn't. A route is the proxy's path to an internal host and port, and Claude can call one on behalf of any member of the organization. Limit access to the warehouse team on the inventory server.